A helpdesk developer at a manufacturing company fields tickets such as "why is my Claude cap lower than my teammate's?" His workaround merges a staff list with notes on group and company settings, then guesses which rule wins for each person.

One call in the Spend Limits API replaces the guesswork for Claude Enterprise organizations. `GET /v1/organizations/spend_limits/effective` returns every current member with three things: the resolved effective spend limit, which is the limit that applies to them; the `source` field, showing where that limit was resolved from; and their period-to-date spend.

Because the limit arrives already resolved, the helpdesk tool can display it without reimplementing inheritance. Comparing two rows answers the typical ticket, for example when one person's `source` is `user` and the other's is `organization`. The call needs an Enterprise Admin API key with the `read:spend_limits` scope.